`rename` error strings in the Claude API memory tool tell Claude why a move failed. The memory tool is client-side, so your application checks both paths and returns the text. A missing source produces the first recommended string below. Something already present at the destination produces the second, and the existing item stays untouched. To mark either as an error, set `is_error` to `true` on the `tool_result` block.

```text
Error: The path {old_path} does not exist
Error: The destination {new_path} already exists
```